**Administrator's reference: Claude Team and Claude Enterprise**

Anthropic's pricing page for Claude compares Team with two Enterprise plans, self-serve and sales-assisted.

| Area | Team and Enterprise | Enterprise only |
|---|---|---|
| Identity | Single sign-on (SSO), domain verification, restricting org creation | Domain capture, migrating accounts using your domains, role-based access, SCIM |
| Deployment | Enterprise deployment of the Claude desktop app, organization-wide skills deployment, setting org instructions | None |
| Oversight | Usage analytics, admin controls for remote and local connectors | Audit logs, Compliance API, inference hooks, Claude Security |
| Data | Model training "None by default" | Custom data retention controls, HIPAA-ready offering |
| Money | Central billing and administration, spend controls, credit cards, adding seats midterm | ACH |

SCIM stands for System for Cross-domain Identity Management. Every item in the right-hand column is on both Enterprise plans and not on Team.

Billing cycles differ as well. Team can be paid monthly or annually, whereas Enterprise is annual in both forms.

The individual plans contrast with this on several points. Free, Pro, Max and Ultra show "No" for each security and administration feature listed for them and for organization-level spend controls. Their model training entry is "Opt-out". Among the paid ones, all of which take credit cards but not ACH, Pro bills monthly or annually, and Max and Ultra bill only monthly.